For a buyer-seller chat translator, a developer wants a precise failure message, such as "out of credit" or "limit reached," and tries to work out the reason from the refused request.

The reason isn't there. In Linked billing, the Claude Platform beta that bills requests to a customer's Claude organization, the error `linked_organization_spend_limit_reached` covers three causes and doesn't say which applies:

1. The app's spend cap, the monthly dollar limit that the customer set for it
2. The organization's **Monthly spend limit**, which covers all of its usage
3. A lack of credit that can pay

The app can't rule any out by calculation, since it can see neither the customer's cap nor how much of it is used. An accurate message lists everything: "Claude refused this request. Please check your spend cap for this app, your organization's Monthly spend limit, and your credit."